# Troubleshooting Notes for Zoom Chatbot Setup

The checks below come from the Team Chat Environment Setup guide in the Zoom plugin for Claude, part of Anthropic's knowledge-work-plugins repository on GitHub.

**You have a Zoom account but are not its owner or an admin.**
The guide's prerequisites call for owner or admin privileges or, failing those, the "Zoom for developers" role. Ask an admin to enable it. The path is User Management → Roles → Role Settings → Advanced features, and both the View and Edit checkboxes for "Zoom for developers" need to be enabled.

**The bot does not show up in Team Chat.**
Check whether Team Chat Subscription is enabled, since a bot will not appear in Team Chat without it. The guide flags this point as critical. The subscription has two webhook settings: a Slash Command that invokes the bot, such as `/mybot`, and a Bot Endpoint URL, which is the webhook endpoint, such as `https://yourdomain.com/webhook`.

**No Bot JID is visible.**
The Bot JID identifies the bot and is needed only for the Chatbot API. Zoom displays it only after Chatbot has been enabled. Open the Features tab in the left sidebar, make sure the Chatbot toggle is on, click Chatbot to expand it and scroll to Bot Credentials. Two values are listed, each shaped like `v1abc123xyz@xmpp.zoom.us`. Use Bot JID (Development) for testing and Bot JID (Production) for live apps.

**The app's management type was changed.**
A Zoom app is either Admin-managed or User-managed, and that setting affects which features and scopes are available. After a move from one type to the other, the guide advises reconfirming the selected features and scopes.